**Caching a prompt whose layers change at different speeds**

Some prompts mix slow-changing and fast-changing material. An insurance agent, for example, may carry a policy manual that stays fixed and claim details that differ on each request. A single sliding breakpoint, which is what Claude API auto caching provides, offers limited control over such layers. Placing your own `cache_control` markers lets the manual continue to be read from cache while the content after it varies. These hand-placed markers are called explicit breakpoints (a breakpoint marks the end of a cacheable prefix), and the limit is four.